A freelance translator has just added an email plugin to Claude and wants to start on his inbox, but he has not signed in yet and is unsure which part of the plugin handles that step.

In the Mailopoly plugin, listed in the Claude marketplace on claude.com, that job belongs to a component called `connect-mailopoly`. Its stated purpose is to sign the user in to Mailopoly so that Mailopoly's email tools work. Its description also says when to use it: when the user asks to connect, sign in to, log in to or set up Mailopoly. A request from the translator such as "log in to Mailopoly" or "set up Mailopoly" matches the cases that the description names, since any of those four ways of asking is covered.